Where do the passwords go? A developer wiring a coworking-space booking agent to outside services has every Claude Managed Agents resource in Git and is about to paste a token into the vault file.

The token does not belong there. `ant apply` (the `ant` CLI, version 2.18.0 or later) manages a vault as a container only, so the file creates and renames it and holds just `display_name` and optional metadata:

```yaml
# vaults/bookings.yaml
display_name: Booking integrations
```

Credentials are added separately, with `ant beta:vaults:credentials create` or an SDK. `ant apply` never reads or diffs them, so a changed secret does not appear in a plan.

Removal deserves caution. Removing a vault with `--prune` archives it, which purges its secrets, and a coding agent never adds that flag on its own.